Kwame administers Microsoft 365 for an architecture practice where the Office Store is disabled. He wants to try Claude in PowerPoint on his own account before giving it to the design teams.

Claude for PowerPoint can be deployed with a custom manifest, an XML file downloaded from https://pivot.claude.ai/manifest-powerpoint.xml and saved to a secure location. With that file, Kwame does the following:

1. He signs in at https://admin.microsoft.com and opens Settings, Integrated apps.
2. He selects "Upload custom apps", chooses "Office Add-in", then "I have a manifest file on this device", and uploads the manifest.
3. He assigns users, choosing among the entire organization, specific users, specific groups, or just himself for admin testing.
4. He reviews the settings and selects "Deploy".

For his trial he picks just himself. The add-in can take up to 72 hours to appear, and PowerPoint may need a restart.